The file `eval/replay.md` in Anthropic's On-Call Kit explains why teams should track the rubber-stamp fraction, the share of a week's diagnoses that humans acted on with no recorded verification step. According to the document, accepting without verifying is the default human behavior when facing a confident, well-formatted diagnosis. It describes the fraction as "the only early warning that the team has stopped cross-examining."